Some organizations prefer that their most privileged Claude account belong to no particular employee. Team and Enterprise plans allow this arrangement. The organization can use a service account that has no tie to an individual user, and that account can serve as Primary Owner, the single role able to provision new seats and request data exports.